**Q: I'm skeptical. Has anyone actually built anything real by looping an agent the Ralph way?**

The README of the Ralph Loop plugin for Claude Code reports three real-world results for the approach, which consists of feeding an AI agent the same prompt repeatedly until the work is complete. In Y Combinator hackathon testing, 6 repositories were successfully generated overnight. One $50k contract was completed for $297 in API costs. An entire programming language called "cursed" was created over 3 months using this approach. These results are the README's own claims, and the $297 figure refers to that single contract.